"Could not parse command" is the reason given when `shlex.split` raises `ValueError` on a command that Claude requested through the Claude API bash tool. Three other reasons exist in the same Python example: "Empty command", "Command '...' is not in the allowlist" and "Shell operator '...' is not allowed". Each is paired with `False`. When none applies, the result is:

```python
return True, None
```

That tuple says only that no obvious mistake was spotted, and it does not establish that the command is safe to run. The function producing these tuples is Anthropic's sample `validate_command(command)`.